Conversion rates, customer lifetime value, inventory efficiency and operational cost reduction are the four measures by which retail executives are advised to judge what AI returns on its investment. Learning to evaluate ROI in these retail-specific terms belongs to the training path for executive leadership, alongside evaluating AI vendors. The list of measures comes from Step 3, "Scale impact," of Anthropic's Enterprise AI Transformation Guide for Retail.